A maintainer reviewing a change to Anthropic's computer use demo wants a written record of one full conversation, including what went to the API and what came back.

The `drive.py` script in the demo's `verify` skill, in the claude-quickstarts repository, produces that record by operating the Streamlit UI through Playwright. It sets the model, picks a tool version, optionally sets the thinking mode, sends a prompt and waits for the loop to go idle. It then dumps the chat transcript and every HTTP exchange: request headers and JSON, and response JSON.

Auth headers are redacted before each exchange is saved:

```python
txt = re.sub(r"(?im)^(`?)(authorization|x-api-key): .*$", r"\1\2: [REDACTED]", txt)
```

The substitution is case-insensitive and works line by line, so the values of `authorization` and `x-api-key` appear in the maintainer's files as `[REDACTED]`.